**After changing plugins in the Claude for Government admin portal, how do I push the changes out to desktops?**

You don't have to push anything. Claude Desktop fetches your organization's plugin list by itself: it syncs once when the app starts and again periodically while it is running.

In practice, you make your change on the **Plugins** card under **Settings > Config**, and each member's Claude Desktop picks it up at its next sync. Newly added plugins are saved at once, while a removal or a change of install behavior requires you to save the change.